**Q: Odd one: my hostname points at an internal address, but the Inference hooks test says "Transport error" instead of "Private or internal IP". Why?**

The two results cover different cases in **Test connection** for Claude Enterprise Inference hooks. "Private or internal IP" appears when the host written in the URL is itself a private or internal IP address, an IPv6 address, or `localhost`. A hostname that resolves to a private address is reported as "Transport error", the same result you get when DNS resolution, the TLS handshake, or the connection fails. Your AI security server needs a publicly routable host.

A third result, "URL rejected", means the URL failed a structural check. Fix it with an `https://` URL on port 443.